The `/model` command in Claude Code began warning before a mid-conversation model switch in version 2.1.108. The reason for the warning is that the next response re-reads the full history uncached, without the benefit of the prompt cache. That release also added a warning at startup that appears when prompt caching has been disabled through any of the `DISABLE_PROMPT_CACHING*` environment variables.